Asana, Atlassian, Canva, Figma, Granola, Linear, and Supabase were the MCP (Model Context Protocol) providers whose connectors Claude admins could authorize centrally as of June 18, 2026, with Slack then marked as coming soon. On the identity side, Okta was supported, and Anthropic said more identity providers were coming soon. This was the launch lineup of Claude's enterprise-managed authorization.